The `async_tools` field in Claude Managed Agents, which lets an agent keep working while tool calls run, needs the latest version of the SDK or the `ant` CLI. An older version doesn't have the field. If `EnvironmentWorker` or the session tool runner serves the session's tool calls, update that component before you use async tools.